**Decision guide: building the agent side of a Zoom Cobrowse SDK integration**

In a Zoom Cobrowse SDK session, the agent is the support person who views a customer's browser. The get-started guide in the Zoom plugin (anthropics/knowledge-work-plugins) supports the following decisions about how agents connect.

**Is Zoom's own agent interface acceptable?** If so, embed the Zoom-hosted agent portal in an iframe. Its `allow` attribute must include five permissions: `autoplay *` for auto-playing media, `camera *` for camera access, `microphone *` for microphone access, `display-capture *` for screen capture and `geolocation *` for location services.

```html
<iframe
  id="agent-iframe"
  width="1024"
  height="768"
  src=""
  allow="autoplay *; camera *; microphone *; display-capture *; geolocation *;"
></iframe>
```

**Does the agent interface need a custom design?** The iframe approach does not permit customizing the portal UI. For a custom UI, use npm integration with Bring Your Own PIN (BYOP) mode, in which your app supplies the PIN that connects agent and customer instead of Zoom generating it.

**Do agents already work from a ticket system?** The guide says BYOP also enables integration with existing support ticket systems and lets case or ticket IDs serve as PINs.

**How many agents need to see one customer?** As many as 5 agents can join a single customer session.

**What if the customer refreshes the page mid-session?** The session attempts to reconnect automatically within a 2-minute window.